The TLS 1.3 protocol version matters to Claude API clients for two reasons. First, the Claude API will require it in the future. Second, turning it on is the recommended remedy when a client or proxy cannot finish a handshake with a server that uses P-384, the key type that certificates for `api.anthropic.com`, `platform.claude.com`, and `claude.ai` are changing to. Enabling the P-384 curve, named `secp384r1`, is the alternative remedy. With either one, the TLS versions and curves already enabled should stay on, because switching them off can break connections.